**Can an app detect an existing connection before the approval step?**

The pushed authorization request won't reveal it. In the Claude Platform OAuth linked billing beta, that request goes through even when the organization or the user profile is already connected elsewhere, so the conflict surfaces only later in the flow. Once it does surface, the developer still isn't told which profile holds the existing connection. Both behaviors belong to the error `user_profile_already_linked`.